An `allowed_hosts` entry, like a host opened by `allow_package_managers`, sets where a Claude Managed Agents (beta) cloud sandbox may connect. It places no limit on what the sandbox sends there. Any request is possible, uploads included: a command can run `git push` or publish a package, using whichever credential that command supplies. The one exception is Go's module services, for example `proxy.golang.org`, which take only some `GET` and `HEAD` requests.